Priya, a data engineer, wrote a reusable set of instructions for cleaning survey exports and packaged it as a skill. Her agent ignores it on half the survey jobs, and on some days it loads the skill for unrelated spreadsheet chores. She keeps rewriting the instruction body, and nothing changes.

She is editing the wrong part. In Agent Skills, the main signal that an agent uses when deciding whether to load a skill is the `description` field in the frontmatter of `SKILL.md`. A description that is under-specified causes missed activations, because the skill stays unused when it would have helped. An over-broad description causes the opposite error and pulls the skill in for tasks that don't need it. Priya has both symptoms, so her fix is to revise the `description` until it says precisely when the skill applies.